An in-house lawyer at a furniture company receives a forty-page consulting agreement from a product designer an hour before a call. She wants to know where to look before anything else.

The `ip-clause-review` skill in the `ip-legal` plugin of Anthropic's claude-for-legal repository answers with an ordering rule. Its Step 2, the assignment gap check, is marked highest priority. For an employment agreement, consulting agreement, SOW (statement of work), work-for-hire contract, or any other agreement where the company should receive an assignment of the counterparty's IP in work product, the skill tells Claude to check the assignment language first. Its reasoning is that ownership and assignment clauses are hard to fix later, and failures surface in M&A diligence, financing and litigation, sometimes years after signing.

She points the skill at the file:

```
/ip-legal:ip-clause-review ~/Documents/vendor-sow.pdf
```

The resulting memo is a draft for attorney review.